The newest Claude Opus model, run at its default effort, is the recommended starting point for most agent workloads on the Claude Platform. Effort is a per-request setting that trades cost against intelligence, and the advice is to leave it at the default at first. The recommendation comes with a second step: measure the model on your own workload. Among the models Anthropic measured, the newest Opus is Claude Opus 5.5, whose default effort is `medium`.